**Ignoring outside MCP servers in a Python agent**

MCP servers can come from a project's `.mcp.json`, from user settings, from plugins and from claude.ai connectors. A Python Agent SDK application that wants to disregard all four places and rely on the servers it passes itself sets `strict_mcp_config=True` in `ClaudeAgentOptions`. This corresponds to `--strict-mcp-config` in the Claude Code CLI and is off by default. The servers to use go in `mcp_servers`, either as a dictionary of configurations (empty by default) or as a `str` or `Path` pointing to a config file.

```python
from pathlib import Path
from claude_agent_sdk import ClaudeAgentOptions

options = ClaudeAgentOptions(
    mcp_servers=Path("config/my-servers.json"),
    strict_mcp_config=True,
)
```